**Q: I've been doubling the slashes on MSBuild switches in git bash for my Zoom Windows SDK project. If I move to PowerShell, I can go back to ordinary single-slash switches, right? Also, how do I force a clean rebuild in git bash?**

A: Right. The Zoom plugin's build-errors guide in Anthropic's knowledge-work-plugins repository uses normal Windows paths and single-slash switches for cmd.exe and PowerShell:

```cmd
"C:\Program Files (x86)\Microsoft Visual Studio\2022\BuildTools\MSBuild\Current\Bin\MSBuild.exe" ^
  ZoomSDKSample.vcxproj /p:Configuration=Release /p:Platform=x64
```

In git bash, add `//t:Rebuild` to get a clean rebuild, with the same double slash as the other switches. The guide also notes that the `.vcxproj` path in a git bash command can be written with either forward slashes or backslashes.